Nothing clears a stored agent conversation by itself in Claude Managed Agents, which is in beta. After an agent has run, gone idle and run again, the record of that interaction stays in place until the developer acts to delete it. This follows from the kind of resource involved: sessions, the long-running interactions that Managed Agents runs, are stateful, and the persisting record is the session's transcript.